**How do I keep one team out of Inference hooks inspection?**

*We turned on Inference hooks for our Claude Enterprise org. Is everybody checked by default, and where do I carve out a group?*

Everybody is, to begin with. Inference hooks hold requests for an allow or deny verdict from your AI security server, and the list of excluded roles starts empty. Every governed request is therefore inspected, unless **Inspect** is set to **Only selected roles**.

To carve out a group, go to **Who is inspected** on the Inference hooks settings page and turn on **Limit by role**, the one switch that controls that whole area. **Inspect** then begins on **Everyone except excluded roles**. Pick the custom roles to leave out in the selector beneath it, which shows the placeholder **Select roles to exclude**.